An "empty response" in the Claude Messages API is one with `stop_reason: "end_turn"`, exactly 2–3 tokens and no content. It typically occurs when Claude determines that the assistant turn is already complete, particularly after tool results. A common cause is sending Claude's completed response back with nothing added. For that reason, a retry without any modification won't help. In Python SDK code, such as a call to `claude-opus-5-6`, the test is `response.stop_reason == "end_turn" and not response.content`.